# How to work through issues by keyboard in Canopy

These steps follow the shortcuts specified for Canopy, the JIRA-like app whose build plan Anthropic published in the archived repository anthropics/riv2025-long-horizon-coding-agent-demo.

1. **Check the reference.** Press ? to show the keyboard shortcuts in a modal.
2. **Find something.** Cmd+K opens global search. Results arrive as you type, after a 200ms debounce, sorted into Issues, Projects and People with the matching text highlighted. For precise queries, advanced search takes JQL-like input and provides a syntax help tooltip, recent searches and saving as a filter.
3. **Change views.** Navigation takes two keys in sequence: G then B goes to the Board, G then L to the Backlog, G then R to the Roadmap, and G then S to Settings. Cmd+[ toggles the sidebar.
4. **Narrow the view.** The / key focuses the filter input.
5. **Act on cards.** On the board, arrow keys move between cards and Space selects one. M assigns the issue to you, T changes its type and P changes its priority.
6. **Open an issue.** Enter brings up the issue detail. There the reference lists E to edit the summary, A to change the assignee, L to change labels and C to add a comment.
7. **Leave the detail.** Cmd+Enter saves and closes, while Escape closes the panel.

The letter C appears twice in the plan. As a global shortcut it creates an issue, provided the cursor is not in an input; in the issue detail it adds a comment.